**I've always understood prompt caching as fuzzy, so a nearly identical request should still hit. Wouldn't any new instruction be fine?**

The matching is exact. In the Claude Messages API, a cache hit happens only when the request prefix equals a recent request byte for byte, up to the cache breakpoint. A mid-conversation system message, meaning a `role: "system"` entry inside `messages`, works within that rule because it goes at the end of the history. Everything earlier stays untouched, the existing cache entry still matches, and only the new message is processed as fresh input. A Python example for a supported model such as `claude-opus-5-6`:

```python
messages = [
    {"role": "user", "content": "Summarize this ticket."},
    {"role": "assistant", "content": "The export job times out on large files."},
    {"role": "user", "content": "Suggest a fix."},
    {"role": "system", "content": "Keep suggestions under five bullet points."},
]
```